Chinedu administers a self-hosted environment where his company's Claude Code cloud sessions run. Some builds are heavy, and he wants to mark those sessions at launch so the orchestrator can tell them apart. Until now, engineers wrote "big job" into the prompt text.

The CLI flag `--metadata <key=value>`, in Claude Code v2.1.328 or later, is meant for this. Used alongside `--environment`, which creates a cloud session on the self-hosted environment with the given ID, it labels the new session for the orchestrator's `--hook-label`:

```bash
claude -p "Run the build" --environment ccpool_abc123 --metadata size=large
```

The flag can be repeated, so one session may carry several key-value labels. Chinedu tells his engineers the one firm rule: secrets never go into these labels.